Ngozi has a Python script on her laptop that serves weather tools over the Model Context Protocol (MCP). To talk to it from Ruby, she began spawning the process herself and writing messages to its input by hand.

The Ruby `mcp` gem already handles this. An `MCP::Client::Stdio` transport takes the command that runs the server and its arguments, and communicates over stdio (standard input and output). An `MCP::Client` wraps that transport, and `connect` opens the connection:

```ruby
require "mcp"

command = "python3"
server_script_path = "weather.py"

transport = MCP::Client::Stdio.new(command: command, args: [server_script_path])
client = MCP::Client.new(transport: transport)
client.connect
```

The order is transport first, then client, then `connect`. In the Ruby MCP client tutorial, `command` is `ruby` for a `.rb` script, `python3` for `.py` and `node` for `.js`. Once connected, Ngozi can list the server's tools with `client.tools`.